**Q: I'm new to the clinic. Can I use client-letter in the Legal Clinic plugin to write a client my advice on their case?**

No. The Claude marketplace listing for Legal Clinic marks the client-letter skill as "NOT substantive advice." Its job is routine client correspondence built from templates. Typical examples are appointment confirmations, document requests and brief "we filed it" updates. The skill writes in plain language, includes required elements and provides supervision routing. A note confirming an appointment or asking a client to send documents fits client-letter, while a letter advising the client on the substance of the case falls outside what the skill is for.